`PauseRecording()` and `ResumeRecording()` are the `IMeetingRecordingController` methods that the Zoom plugin's Windows Meeting SDK example uses to pause a local recording and continue it. Each returns an `SDKError`, and the example compares that value with `SDKERR_SUCCESS` before it prints a confirmation. Both wrappers exit early when the controller pointer is null.

```cpp
void pauseRecording() {
    if (!g_recordController) return;
    
    SDKError err = g_recordController->PauseRecording();
    if (err == SDKERR_SUCCESS) {
        std::cout << "Recording paused" << std::endl;
    }
}

void resumeRecording() {
    if (!g_recordController) return;
    
    SDKError err = g_recordController->ResumeRecording();
    if (err == SDKERR_SUCCESS) {
        std::cout << "Recording resumed" << std::endl;
    }
}
```